**Decision guide: how the Linear bridge answers a Managed Agents webhook**

When Anthropic delivers a Claude Managed Agents webhook, the response code decides what happens next. A 2xx tells Anthropic that the event was handled or deliberately ignored. Anything else triggers a retry, which carries the same top-level `event.id`, and about 20 consecutive failures auto-disable the endpoint. The Linear bridge quickstart (`managed-agents/linear` in anthropics/claude-quickstarts) posts agent replies into Linear issues, and it guards each reply with `linear_route_sig`, a single-use signature in session metadata. Its choices follow from those rules.

**Was the reply delivered?** Return 2xx, mark the `event.id` handled, and delete `linear_route_sig`. The deletion matters because anyone with workspace credentials can message a signed session again, and its next idle would otherwise post their text. With the signature gone, later idles are refused.

**Did handling throw on something a retry could fix?** Leave the id unmarked, because a retry discarded as a duplicate means a lost reply. The signature also stays in the metadata so that the retry can verify.

**Is the first attempt for this `event.id` still running?** The duplicate gets a 503 and not a 204. An ack at this point would record the event as delivered before anyone knows the result.

**Is it a Linear error that no retry can fix?** The bridge logs it and acks instead of throwing, so that it does not count toward the auto-disable limit. The cases are a missing token for the org, a revoked install or refused token refresh, and an agent session that Linear has closed. Whenever the bridge decides it will never deliver, it deletes the signature just as it does after a delivery.